Sizing a worker pool for Claude Managed Agents (beta) involves one listed concurrency figure, and it is 5. The same endpoint group also has the smallest per-minute allowance: 60 requests for the organization, shared by all of the group's operations with no separate budget for creates. That group is Environments, reached in the Python and TypeScript SDKs through `client.beta.environments.*`. Neither of the two groups for Agents, Sessions and Vaults lists a cap on concurrency.